`CLAUDE_CODE_DISABLE_WORKFLOWS` is the Claude Code environment variable that disables workflows when set to `1`. It does the same job as the `disableWorkflows` setting, so either one turns the feature off. A variable exported in your shell lasts for that terminal session, which suits a temporary change on macOS, Linux or WSL:

```bash
export CLAUDE_CODE_DISABLE_WORKFLOWS=1
claude
```